**Stopping now does not roll anything back**

An agent on Claude Managed Agents (beta) has written a file and sent a request, and you want it to go no further. You can cut off the model response at once, with the caveat that a tool call already under way may finish. The file and the request remain as they are. The session moves to `idle`, or stays `running` if a workflow run holds it there, and it picks up again when you next send a message. All of this comes from sending the `user.interrupt` event alone.